**Worked Example: Testing the dcf-model Skill's WACC Formulas With Sample Numbers**

Among the model-construction practices in Anthropic's dcf-model skill (financial-services repository) is testing while building, which means entering sample numbers to verify formulas. The figures below are invented for illustration and run through the skill's formulas for the weighted average cost of capital (WACC).

Suppose a stock price of $40.00, 100.0 million shares, total debt of $1,500M and cash of $500M. The capital structure formulas give:

- Market Cap = Price × Shares = $4,000M
- Net Debt = Total Debt − Cash = $1,000M
- Enterprise Value (EV) = Market Cap + Net Debt = $5,000M

Weights are measured against enterprise value. Equity Weight is Market Cap / EV, or 80.0%, and Debt Weight is Net Debt / EV, or 20.0%. With a sample cost of equity of 10.0% and an after-tax cost of debt of 5.0%, the formula WACC = (Cost of Equity × Equity Weight) + (After-tax Cost of Debt × Debt Weight) yields 8.00% + 1.00% = 9.00%.

The skill also asks for sum checks and balance checks where applicable. One that fits here is that the two weights add to 100%, since market cap and net debt together make up EV. Its remaining practices are to build incrementally, finishing one part before the next, to keep similar calculations in similar patterns, and to comment complex formulas.

In the skill's three-case framework, the Base case uses the current market-implied WACC. That case pairs it with revenue growth from consensus or management guidance, moderate margin expansion based on operating leverage, standard capital expenditure (CapEx) assumptions and GDP-aligned terminal growth of 2.5-3.0%.